**The second redirect URI for Claude Code in the terminal**

A second redirect URI is needed for identity provider sign-in to Amazon Bedrock in Claude Desktop on 3P when three conditions hold: the configuration is managed from the Enterprise Admin Console, developers sign in to the organization from Claude Code in the terminal, and the sign-in flow isn't `broker`. The administrator adds it before developers use Claude Code 2.1.336 or later. With the `broker` flow (the OS identity broker), Claude Code in the terminal can't use the proxy until browser sign-in is allowed, and those steps include adding the redirect URI.